**How do I identify my organization's transparency log, and can that identifier change?**

*I'd like to pin something in our verifier's config, but I'm worried it will rotate on us.*

Pin the origin string. Each organization has a single Access Transparency transparency log (beta, read through the Claude Compliance API), and the origin is the fixed name of that log:

```
axt.anthropic.com/<your organization UUID>
```

It stays the same for as long as the organization exists. The origin appears in every checkpoint, the signed statement of the log's current state. Build the string yourself from the UUID shown on the Organization page of the Claude Console, and don't take it from an API response.